**Hardening an executor without starting from scratch**

Adding delays between actions, validating actions and logging them are practices worth building into the code that carries out Claude's browser calls. So are good prompting and control over accumulated screenshots. A developer writing an executor for the browser use tool (`browser_toolset_20260801`) can take all of this from the computer use tool's guidance, which is valid for browser executors too. If the job later extends past webpages to a whole desktop, the computer use tool itself is what Claude needs.